**Q: Can one Claude skill call or import another? I want my report-writing skill to always pull in my brand guidelines skill.**

There is no explicit link of that kind: a Claude skill cannot reference another skill. Skills can still build on each other, though, because Claude can use multiple skills together automatically. This ability to combine skills is called composability, and it is one of the most powerful parts of the feature.

For your setup, keep the report skill and the brand skill separate and focused. Claude decides when to invoke each skill from its description in skill.md, so make both descriptions specific about when they apply. Then try some report prompts and review Claude's thinking to see which skills it loads.